Two or three indicators used to be the basis that teams worked from, until all core indicators began to inform the pilot health team's strategic planning. By Kristy Crabtree's account, health care workers turned to strategic thinking as early as their first data review meeting. The change followed the introduction of the dashboard that the International Rescue Committee, where Crabtree leads technology for programs globally, built with Claude.